The tunnel client's log and the proxy's log in a Claude Enterprise MCP tunnel record connection and request errors, and an MCP tunnel's logs can hold sensitive data. When a troubleshooting fix doesn't work and you plan to send log lines to your Anthropic account team, read through those lines first. The review comes before sending, not after. Tunnels in research preview follow this guidance only on release 3.0.0 or later.